Taking action and handling whole tasks, instead of just answering queries, was the model improvement that mattered most for the AI coding platform Cursor, according to co-founder Michael Truell. He also listed gains in intelligence, model user experience, personality and writing clean code. The releases he credited with these big step-ups, in order, were Claude Sonnet 3.5, Sonnet 3.7 and Sonnet 4.